**An API removal in an organization with data outside the US**

For an organization that stores data outside the US, removing a repository from a Claude Tag Bundle through the Claude Tag API (beta, Claude Enterprise organizations only) leaves the repository's ID in the Activity Feed but not its name. A second condition has the same result, with no requirement that the API made the change: the organization uses, might use, or couldn't be checked for a customer-managed encryption key. The affected field is `github_access_changes` on `ccr_agent_proxy_profile_updated`.